# How to stream text from `claude -p` into a terminal

Claude Code's non-interactive mode (`claude -p`) can deliver its answer token by token while it is being generated. These steps set that up from a shell.

**1. Turn on streaming.** Three flags work together: `--output-format stream-json`, `--verbose` and `--include-partial-messages`.

```bash
claude -p "Explain recursion" --output-format stream-json --verbose --include-partial-messages
```

The output is a series of lines, and every line is one JSON object that describes an event.

**2. Keep only the text.** When raw events are more than you want to see, pipe them through jq and select the text deltas:

```bash
claude -p "Write a poem" --output-format stream-json --verbose --include-partial-messages | \
  jq -rj 'select(.type == "stream_event" and .event.delta.type? == "text_delta") | .event.delta.text'
```

Here `-r` makes jq print raw strings with no surrounding quotes, and `-j` leaves out the newline after each value, so the tokens run together as continuous text.

**3. Locate the final answer by type.** A successful `result` message carries any final response text, the running cost total and session metadata. Identify it through its `type` field instead of its position. Another message, such as a task notification, can come after a result and begin a new turn, so a stream can continue past its first `result`.

**4. Read promptly.** A slow consumer causes output to queue up. Before exiting, Claude Code gives that queue up to 30 seconds to drain.